**Q: I've added the redirect URI for Microsoft sign-in in Claude for Microsoft 365. What permissions does the Entra app need now? We have one team on a gateway and one on Foundry.**

Grant admin consent for the app's permissions. The specific ones depend on what the add-in connects to.

A gateway that takes an ID token needs these Microsoft Graph delegated permissions:

```text
openid
profile
email
User.Read
```

For Foundry, two things are required. The app needs the Azure Cognitive Services delegated permission `user_impersonation`, and members need the Cognitive Services User role on the resource. The Entra app in question is the one on your Connection page under Desktop 3P, which the add-in uses to connect with the work account signed in to Office.